**`BetaRunnableTool` in the Claude Java SDK**

`BetaRunnableTool` defines one tool for the Java SDK's tool runner, a beta helper that handles the tool-calling loop. It pairs an input class with a function that runs when Claude calls the tool. On the input class, `@JsonClassDescription` supplies the tool's description, and `@JsonPropertyDescription` on each public field describes that parameter.

```java
@JsonClassDescription("Get the current weather in a given location")
static class GetWeather {
    @JsonPropertyDescription("The city and state, e.g. San Francisco, CA")
    public String location;

    @JsonPropertyDescription("Temperature unit, either 'celsius' or 'fahrenheit'")
    public String unit;
}

BetaRunnableTool getWeather = BetaRunnableTool.of(
    GetWeather.class,
    input -> BetaToolResultBlockParam.Content.ofString("20°C, Sunny"));
```